After emailing a proposal, a solar panel salesman usually hears nothing for days and has no idea whether the customer opened it. He wants to send his slides as a link and then check on the response.

Pitch, a plugin in the Claude marketplace, says in its listing that users can set up share links and track engagement. Five of the plugin's tools relate to this. For the links themselves there are `create-presentation-link` and `list-presentation-links`. For engagement there are `get-presentation-link-analytics`, `get-presentation-link-visit` and `list-presentation-link-visits`. All five names contain "presentation-link," and three of them mention analytics or visits. The listing's tagline ends on the same ability, saying that users can share presentations and "then see who engaged with them."